Someone who wants to analyze their finances, sort transactions into categories, or prepare a payment or transfer while working in Claude can do so by linking their Mercury account. Payments and transfers prepared this way are set up for approval in Mercury. The connection is made through the Mercury plugin, which appears in the Claude marketplace with an "Add to Claude" link.